**New to this. I haven't connected my CRM or email to anything yet. Can I still get use out of Anthropic's Sales plugin?**

Yes. Anthropic's Sales plugin, from the GitHub repository anthropics/knowledge-work-plugins, can run on files alone. When nothing is connected, you upload what you have, such as a pipeline export, a call transcript or a list of accounts, and the skill works from that file.

The plugin is also built to work with the tools a sales team already uses. Those are the CRM, email, calendar, chat and call recorder. So there are two ways to supply it with information: connect those tools, or upload files when you have no connections set up.